A startup's first marketing hire wants an AI to draft a new homepage, but earlier attempts came back generic and off-voice. He wonders what the tool needs to be given before it starts.

Joe Stych, Zapier's Head of Product Marketing, laid out his setup for Claude Cowork in Anthropic's Zapier Q&A. He connected Cowork to Zapier's homepage, to a custom skill he built from the company's product marketing (PMM) guidelines, and to internal tools through Zapier MCP, so it could pull context such as Slack threads and Glean searches. The workflow begins with two key inputs. One is the existing homepage, which serves as the baseline. The other is project-specific product marketing guidance covering voice, positioning intent and operating context. These are loaded through custom skills, which Stych described as reusable instructions encoding how his team writes and thinks about positioning.